**Q: All the Schwab tools in Claude for Financial Advisors are reads, so none of them changes anything on my side. Correct?**

Not quite. The plugin's Schwab read rules say that every Schwab tool reads, but one also changes something: `schwab-as-list-alert-details` marks each alert it returns as viewed in the advisor's Schwab alert inbox, in the advisor's name.

Anthropic's rules therefore tell Claude never to call that tool to fill a field. Claude is to call it only when the advisor asks what an alert says, and it must first tell the advisor that reading the alert marks it as viewed. In all other cases a read should leave the alert inbox as it found it.